**Q: Our identity provider is AD FS, and the relying-party identifier is a `urn:` value rather than a URL. Will Claude Desktop take that for OIDC sign-in?**

From v2.9939.2, yes. That Claude Desktop release (2026-09-24) let the `resource` field of the OpenID Connect sign-in objects `inferenceIdpOidc` and `inferenceGatewayOidc` accept an identifier with a scheme of its own, such as `urn:…`, besides a web address. The identifier goes to the identity provider exactly as written. A value with no scheme is still sent as `https://<value>`.

Time the rollout carefully. Earlier releases accept only a web address, and when `resource` carries such an identifier they ignore the whole sign-in object, not just that field. Deploy the `urn:` value only once every device has updated.